# Notion Properties and the Conditions That Filter Them

In the Notion API, a database is a container, and each of its data sources owns a schema and rows. The rows are pages. According to the Notion API reference in the notion-api skill of Anthropic's claude-tag-plugins repository, both objects have a `properties` map keyed by property name, but the contents differ. A data source maps a name to `{id, type, <type>: {config}}`, which describes the property. A page maps a name to `{id, type, <type>: <value>}`, which holds the data. Filters are keyed by name and type, and each type has its own list of conditions.

**Text.** The `title` and `rich_text` types share eight conditions: `equals`, `does_not_equal`, `contains`, `does_not_contain`, `starts_with`, `ends_with`, `is_empty` and `is_not_empty`. Text conditions also apply to `url`, `email` and `phone_number`.

**Numbers.** The `number` type offers `equals`, `does_not_equal`, `greater_than`, `less_than`, `greater_than_or_equal_to`, `less_than_or_equal_to`, `is_empty` and `is_not_empty`. A `unique_id`, whose value is `{prefix, number}`, uses number conditions.

**Equality tests.** Both `select` and `status` accept `equals`, `does_not_equal`, `is_empty` and `is_not_empty`. A `checkbox` accepts only the first two.

**Membership tests.** The types `multi_select`, `people`, `relation`, `created_by` and `last_edited_by` accept `contains`, `does_not_contain`, `is_empty` and `is_not_empty`.

**Presence only.** A `files` property can be tested with `is_empty` and `is_not_empty`.